The tool lists that an agent declares in its frontmatter, under `tools:` and `disallowedTools:`, were already respected in interactive Claude Code sessions, and release 2.1.119 (April 23, 2026) made them apply under `--print` as well. That version also applied a built-in agent's defined `permissionMode` when the agent was selected on the command line with the following flag:

```bash
claude --agent <name>
```